**Setting up the client with no key in the code**

No API key appears in the code of Anthropic's Python support chatbot. The walkthrough expects the Claude API key in the `ANTHROPIC_API_KEY` environment variable, calls `load_dotenv()` (imported from `dotenv`), and creates the client with empty parentheses using `Anthropic` from the `anthropic` package. Settings arrive through one more import, `IDENTITY, TOOLS, MODEL, get_quote` from `config`.

```python
def __init__(self, session_state):
    self.anthropic = Anthropic()
    self.session_state = session_state
```

The second assignment saves the object whose `messages` list is the chat history. Both lines form `ChatBot.__init__` in `chatbot.py`.